**Q: I administer Claude Code for our company, and we run internal plugin marketplaces. How do I control which of them can show up in the plugin suggestions that developers see?**

Set the `pluginSuggestionMarketplaces` managed setting. Claude Code 2.1.152 added it on May 27, 2026. It works as an allowlist: admins name the organization marketplaces whose plugins may be suggested to users.

The suggestions in question are context-aware tips, the hints through which Claude Code can recommend a plugin. Because `pluginSuggestionMarketplaces` is a managed setting, it was introduced for admins to configure. Add each of your organization's marketplaces that you want to be eligible for these tips.